You can still tell which MCP server or secret name a retired credential was registered under, even though the token itself no longer exists. In Claude Managed Agents (beta), that combination describes a vault credential that was archived. Archival removes the secret payload but leaves `mcp_server_url` or `secret_name`, the credential key, readable. A deleted credential offers no such trace, since deletion is a hard delete that retains no record.